**Five misconceptions about project tags in usage and cost reports**

The beliefs below concern the Usage and Cost Analytics API's project tag reporting, which is in beta (header `analytics-usage-cost-2026-08-24`). A project tag is a key and value, such as `team` and `Search`.

*"The SDK keeps my filter out of the URL."* It doesn't. The SDK's `tags` parameter (`Tags` in C# and Go, `--tags` in the `ant` CLI) nests keys and values like this:

```json
{"claude_project": {"team": ["Search"]}}
```

That structure becomes `tags[claude_project][team][]=Search` in the URL, so both key and value can show up in request logs.

*"Grouping hides everything about the tag."* Grouping by the tag and reading the rows for one value does keep that value out of the URL and request logs. The key is still in the URL, and the request has to fit the limits on grouping by project tag.

*"Tags ignore case."* Only keys do. `Search` and `search` are different values in a report request. Rows also spell each key the way it's stored, whatever spelling you sent, so code must read rows with the stored key.

*"An empty filter entry always means untagged usage."* For a key that your organization has created, `tags[claude_project][team][]=` selects usage that has no value for it. For a key that was never created, the empty entry matches all usage, and any value matches nothing.

*"Each tag takes one of the five `group_by` slots."* Project tags don't count toward the API's limit of five dimensions, but `claude_project_id` does. A request grouped by project or project tag also can't group by `rbac_group_id` or filter with `rbac_group_ids`, and trying returns a `400` error.